Program status updates on a user profile are marked in the Claude API's beta webhooks by the type string `"user_profile.program_status_updated"`. A handler finds the triggering profile in `user_profile_id`, which takes the place of the deprecated `id` field, and the organization in `organization_id`. Unlike vault or memory store events, this one carries no `workspace_id`. The object is named `BetaWebhookUserProfileProgramStatusUpdatedEventData`.